Ravi's company uses Claude Platform on AWS. He copied a colleague's command for listing a vault's credentials, but that command targets `api.anthropic.com` with an Anthropic API key, while Ravi works with AWS access keys and a session token.

On Claude Platform on AWS, the beta List Credentials endpoint has a regional AWS address, and curl signs the request with SigV4 using AWS credentials:

```bash
curl https://aws-external-anthropic.$AWS_REGION.api.aws/v1/vaults/$VAULT_ID/credentials \
    -H 'anthropic-version: 2026-10-21' \
    -H 'anthropic-beta: managed-agents-2026-04-01' \
    --aws-sigv4 "aws:amz:$AWS_REGION:aws-external-anthropic" \
    --user "$AWS_ACCESS_KEY_ID:$AWS_SECRET_ACCESS_KEY" \
    -H "x-amz-security-token: $AWS_SESSION_TOKEN" \
    -H "anthropic-workspace-id: $ANTHROPIC_AWS_WORKSPACE_ID"
```

The region appears twice, once in the host name and once in the `--aws-sigv4` string. The `--user` option carries the access key ID and secret key, the `x-amz-security-token` header carries the session token, and `anthropic-workspace-id` carries the workspace ID. The version and beta headers match those sent to the Claude API directly.